Picking up a running Claude Managed Agents session again from Go means combining what already happened with what arrives next. The live connection is opened before anything is read, and it buffers events while the client fetches the past ones. Reading from the live connection comes last. In SDK terms, step one is `client.Beta.Sessions.Events.StreamEvents`, step two is `client.Beta.Sessions.Events.ListAutoPaging`, and step three is the `stream.Next()` loop.

```go
// 1. open; the stream buffers
stream := client.Beta.Sessions.Events.StreamEvents(ctx, session.ID, anthropic.BetaSessionEventStreamParams{})
defer stream.Close()
// 2. list past events
history := client.Beta.Sessions.Events.ListAutoPaging(ctx, session.ID, anthropic.BetaSessionEventListParams{})
for history.Next() { /* collect IDs */ }
// 3. tail
for stream.Next() { /* live events */ }
```